Flagging the inbox and calendar items that need a user, drafting replies for that user's approval, and sending a brief in the morning are among the abilities Anthropic lists for its proactive agent. Assembling a brief, deck or dashboard is on the list as well. These abilities belong to Claude Duet, a research preview that runs on Opus 5.5.